**Just got the `Claude Tag Admin` permission. What can I do with it?**

As a Claude Tag admin, a role available on Enterprise, you can work with most of the admin page for Claude Tag, Claude's presence in Slack channels. You can create and edit access bundles and attach them to the organization, a workspace, or a channel. You can change workspace and channel settings such as instructions and the default model, and use the switches that turn Claude Tag on or off for every channel, a workspace, or a channel. A scope's guest setting is yours to set to `Restrict` or `Channel only`, while `Full access` and `Inherit` for guests remain with an Owner.

Managing channel managers has a further condition: your role must also set Identity & Access to `Can manage`.